Workload Authorization Grant (WAG) is an open standard that gives each agent its own credential. In announcing support for it on December 8, 2026, Anthropic named three problems that arise when credentials aren't tied to a single agent. First, systems can't tell which agent is calling. Second, agents often get more access than they need. Third, cutting off one agent means replacing the key for all of them.